**Catching unmentioned tradeoffs and questionable results in Claude Code**

During a longer task, Claude may pick one side of a tradeoff without flagging it, or a result may be off in a way you didn't notice. Claude Code v2.1.287 or later has an opt-in feature for this: it searches for a single item you might have overlooked and displays it as a brief note beginning with "Heads up" above the prompt input. The feature is named "You should know", and it stays off until you enable it.